Before contacting your Anthropic account team about a card that won't select, rule out the bucket. The case arises on Claude Models on Google Cloud (Anthropic managed) when you switch the Claude Console's Data retention page to your new workspace and can't choose **Enterprise Frontier Safeguards**, the beta feature. A bucket that passed its test means the account team is the next stop. The test in question is named **Test setup**.